After moving a server-maintenance agent to a different Claude model, an operations engineer wants to silence its running notes ("Disk check passed, moving to certificates") to save time. The plan is to carry over a prompt line that tells the agent to write nothing between tool calls.

That line needs a model-specific check first. On Claude models that write progress updates, the notes written between tool calls come back from the Claude API as thinking blocks. Anthropic's documentation on thinking lists which models do this. Look up the target model there and read its migration notes before adding the instruction.

Dropping commentary remains a candidate to test where nobody reads it, since output tokens, thinking included, are written one at a time. It can cost quality, because commentary can help keep the model on track on long tasks. Decide from the eval, the agent's quality test set, run on the target model.